Is an operator stuck with a bad value after setting up an MCP tunnel in Claude Enterprise? Not when the value is a domain or an ID. Imagine finishing setup and then noticing that the saved domain isn't the intended one, or that the saved ID is the wrong one. In both cases, what setup saved can be changed to the right value. Anthropic's MCP tunnel reference for Claude Enterprise files this correction under the heading Wrong domain or ID.